A training manager, Victor, plans to invite 70 staff from his company's other division to an onboarding checklist he made as a Claude artifact. He assumes they count as insiders, and that removing them later will take the checklist back entirely.

Both assumptions are wrong. On Claude Enterprise plans, inviting colleagues from another organization under the same parent organization is in beta, and those colleagues count as people invited from outside your organization. That includes the limit of 50 people per artifact, which counts pending and accepted invitations, so Victor can't invite all 70 to one artifact.

Copies also outlast access. At any access level, even Viewer, an invited colleague can duplicate most artifacts into their own organization. Removing their access to Victor's original doesn't remove that copy.